**My URL policy never fires when Claude goes back a page. Bug?**

*I'm logging calls to my `urlPolicy` function in the beta browser toolset of Anthropic's TypeScript SDK, and history moves don't appear. I was treating it as a firewall for the browser.*

That is expected behavior. The SDK calls the URL policy, your function for allowing or refusing URLs, only for `navigate`, and it skips the call when the value is `"back"`, `"forward"`, or `"reload"`. Python's `url_policy` works the same way.

Don't think of it as a firewall: it looks only at the URL in each `navigate` call and isn't a network control. To cover other traffic, intercept requests in your driver and put egress rules on the container.